**Q: Claude won't run my shell command in the GitHub action. Why?**

The permission mode is the thing to check. In Claude Code Action (`anthropics/claude-code-action`), auto mode is the default. Under auto mode, any Bash command that no allow rule covers is decided by a safety review, and that review can block your command. If the workflow sets `--permission-mode acceptEdits` or `default`, most Bash commands are denied unless they are allowed. Individual commands can be allowed with `--allowedTools` in the `claude_args` input:

```yaml
claude_args: |
  --allowedTools "Bash(npm:*),Bash(git:*)"  # Allows npm and git commands without asking
```